# Decision guide: does an MCP tunnel on Claude Platform fit your project?

Work through these questions before planning a deployment.

**Where will the MCP servers be called from?** If the callers are Claude Managed Agents or the Messages API, and the Model Context Protocol (MCP) servers live in your private network, a Claude Platform tunnel is the match: it connects a workspace to those servers. If people will use the servers from claude.ai, you need a different thing, an MCP tunnel in Claude Enterprise. That tunnel is set up separately and comes with network requirements and a security model of its own, so the Claude Platform details should not be assumed to apply to it.

**Can the project accept research-preview terms?** MCP tunnels on Claude Platform are a research preview on the Claude API. Anthropic offers them "as-is", with no commitment on uptime, support, or continuity, and may change or discontinue them at any time. The underlying transport comes from a third-party network provider, Cloudflare, which makes no availability commitment for it. A workload that needs guaranteed availability will not get that guarantee here.

**Do you have access?** Access is by request, using the form at https://claude.com/form/mcp-tunnels.

**Is zero data retention required?** The feature is not eligible for zero data retention (ZDR). Its beta header is `mcp-client-2026-11-21`.

**Is your model supported?** The supported model IDs are:

- claude-fable-5-2, claude-fable-5-1, claude-fable-5
- claude-mythos-5-2, claude-mythos-5-1, claude-mythos-5, claude-mythos-preview
- claude-opus-5-6, claude-opus-5-5, claude-opus-5, claude-opus-4-8, claude-opus-4-7, claude-opus-4-6, claude-opus-4-5-20251101
- claude-sonnet-5-6, claude-sonnet-5-5, claude-sonnet-5, claude-sonnet-4-6
- claude-haiku-5-5, claude-haiku-4-5-20251001